# Decision guide: which skip variable restores Claude Code fast mode behind a gateway or proxy?

Claude Code checks your organization's fast mode availability with a direct request to `api.anthropic.com` before offering fast mode, its high-speed configuration, on the Anthropic API. Gateways and proxies can disturb that check even when the organization has fast mode enabled. Two environment variables address this, and they are not interchangeable. Start from the message that `/fast` shows.

| Message | Your configuration | Set to `1` |
|---|---|---|
| "Fast mode is currently unavailable" | Gateway in `ANTHROPIC_BASE_URL`, with a gateway-issued `ANTHROPIC_API_KEY` not in Anthropic API key format | `CLAUDE_CODE_SKIP_FAST_MODE_NETWORK_ERRORS` |
| "Fast mode is currently unavailable" | `CLAUDE_CODE_DISABLE_NONESSENTIAL_TRAFFIC` is set | `CLAUDE_CODE_SKIP_FAST_MODE_NETWORK_ERRORS` |
| "Fast mode has been disabled by your organization" | Only `ANTHROPIC_AUTH_TOKEN`: no claude.ai login, no API key, no cached success | `CLAUDE_CODE_SKIP_FAST_MODE_ORG_CHECK` |
| "Fast mode has been disabled by your organization" | A proxy answers the check with its own page | `CLAUDE_CODE_SKIP_FAST_MODE_ORG_CHECK` |

In the first two rows, the check is never sent and no earlier success is cached, so Claude Code has no answer to rely on.

The last two rows end in a false conclusion that fast mode is disabled. With a token alone, Claude Code reaches that conclusion without sending any request. With interception, such as an HTTP 200 block page from a TLS-inspecting proxy, it misreads the proxy's page as the organization's refusal. `CLAUDE_CODE_SKIP_FAST_MODE_ORG_CHECK=1` skips the check altogether, whereas `CLAUDE_CODE_SKIP_FAST_MODE_NETWORK_ERRORS` doesn't apply to those two situations.